**Runbook: Verifying and Tearing Down a Demo Built with the Anthropic Terraform Provider**

**Scope.** A demo configuration holds two Claude Managed Agents resources created by the Anthropic Terraform provider (beta): an `anthropic_beta_environment`, the isolated cloud container where tools run, and an `anthropic_beta_agent`, the bundle of model, system prompt and tools.

**Right after the apply.** Run `terraform plan` a second time. The expected report is `No changes`. When the plan instead lists changes that nobody made, treat it as a bug and open an issue in the `anthropics/terraform-provider-anthropic` GitHub repository.

**When the demo is over.** Going straight to `terraform destroy` ends in an error. This is intended: deletion protection is on by default and blocks the destroy until it is switched off. Proceed in this order.

1. Insert the following line in the environment block and again in the agent block. Both resources need it.

   ```hcl
   deletion_protection = false
   ```

2. Apply the edit.

   ```bash
   terraform apply
   ```

3. Destroy.

   ```bash
   terraform destroy
   ```

**Expected outcome.** The two resources end differently.

| Resource type | Result of `terraform destroy` |
| --- | --- |
| `anthropic_beta_environment` | Deleted |
| `anthropic_beta_agent` | Archived |

**If the destroy still errors.** Check first that the line appears in each resource block, and then that step 2 ran between the edit and the destroy.

**Reporting back.** Describe the environment as deleted and the agent as archived, because the destroy does not delete the agent.